https://portal.anthropic.com/programs/efs-application is the address where companies on Claude Platform begin applying for Enterprise Frontier Safeguards, which is in beta. The page belongs to Anthropic's Verification Portal and takes your Console account for sign-in. Anyone who creates an account at this point selects **Company or organization**. Next, choose the organization that applies, click **Start application**, and follow the prompts from there.